Dae-ho coordinates volunteers at a community food bank. He has written instructions for building the weekly shift roster, a short script that sorts the sign-ups, and a reference sheet of pickup locations. He wants an AI agent to learn the task, and he asks what shape the package should take.

Agent Skills, the open standard that gives agents specialized knowledge and workflows, defines that shape. A skill is a folder with a SKILL.md file that teaches an agent a task, along with any scripts or reference material the agent needs.

So Dae-ho creates a folder for the roster task and puts his instructions in a file named SKILL.md. The sorting script and the locations sheet go in the folder too, since the agent needs both for the job. Anthropic gave this definition on Oct 22, 2026, when it announced donating Agent Skills to the Agentic AI Foundation.